**Briefing: the Plugins page on Claude Enterprise plans**

Anthropic announced in the Claude changelog on December 7, 2026 that the Plugins page is now available on Claude Enterprise plans. The change gives Enterprise members one place for everything they add to Claude, and a member's own plugins are listed first on that page.

*What members see.* The Plugins page takes the place of Customize in the sidebar. Skills and connectors now appear on it as plugins, so a member looking for either kind of addition goes to the same page.

*Where it is arriving.* At the time of the announcement, the page was rolling out to Enterprise plans in both the web app and the desktop app. It is on by default.

*A related restriction.* The same changelog entry describes a block that depends on an Enterprise switch named "Plugins and skills". Since November 30, 2026, Enterprise organizations that have this switch off have had synced plugins blocked in two places in Claude Desktop: Cowork and the Code tab. Chat already blocked synced plugins for those organizations, so the November 30 change extended an existing block to two more places.

Two separate defaults and settings are therefore in play. The Plugins page itself is on by default, while the block on synced plugins applies to Enterprise organizations whose "Plugins and skills" switch is off.